**Q: I'm not much of a terminal person. Is there a web page where I can look at what my Claude Managed Agents runs did and what they cost?**

A: There is a Console UI: go to platform.claude.com and open Managed Agents. It shows a list of sessions, a session being one running instance of an agent, and a session viewer. The viewer has a timeline minimap, a transcript grouped by model request, and an Inspector panel with five tabs: Session, Events, Tools, Resources and Threads. The Inspector includes cost and spend against a budget. Access depends on your role, because the session viewer is for Developer and Admin roles only.